Multiplying every model's input price by 10% overstates cached-read costs on eight Claude models. For Claude Sonnet 5.5, Claude Sonnet 5.6, Claude Opus 5.5 and Claude Opus 5.6 the correct share of the base input price is 5%. For Claude Mythos 5.1, Claude Fable 5.1, Claude Mythos 5.2 and Claude Fable 5.2 it is 2.5%. The 10% figure is the prompt caching read rate only for the remaining models.